**How to name columns when flattening ASM**

The instrument-data-to-allotrope skill in Anthropic's Bio-Research plugin converts ASM, a nested JSON format for instrument data, into flat CSV tables. Its flattening guide sets a naming convention and maps specific fields to specific columns.

1. **Write names in snake_case with descriptive suffixes.** Replace the hyphens in ASM names with underscores: `viable-cell-density` becomes `viable_cell_density`.

2. **Handle values and units.** Add `_unit` for a `.unit` field. Add `_value` for a `.value` field, or omit it if it is obvious.

3. **Rename the instrument fields.** Within `device-system-document`, the `device-identifier` goes into `instrument_serial_number` and the `model-number` goes into `instrument_model`.

4. **Carry over the shared measurement fields.** Within `measurement-aggregate-document`, leave `analyst` unchanged and write `measurement-time` as `measurement_datetime`.

5. **Map each entry of `measurement-document[]`.** The guide shows these mappings:

```
measurement-document[].
  sample-identifier              → sample_id
  viable-cell-density.value      → viable_cell_density
  viable-cell-density.unit       → viable_cell_density_unit
  viability.value                → viability_percent
```

The density value is a case where `_value` is omitted, and the viability value gets the descriptive suffix `_percent`.

6. **Apply the same style to plate data.** In the guide's simplified plate-reader example, `plate-identifier` is written as `plate_id` and `well-location` as `well_position`. The absorbance object, which has a `value` and a `unit`, yields two columns named `absorbance` and `absorbance_unit`, and every well occupies its own row.

Several of these mappings are renames and not simple hyphen swaps. `device-identifier`, `model-number`, `measurement-time`, `sample-identifier`, `plate-identifier` and `well-location` all receive different wording in the flat table.